**"Show me which platforms are disabled" in tres-settings-management**

The tres-settings-management skill, shipped in the TRES Finance plugin for Claude Code, handles this request in two steps. First it has Claude execute a query against the TRES MCP GraphQL API:

```graphql
query { admin { disabledPlatforms } }
```

Second, it tells Claude to present the platforms as a clean list. When the query returns many results, the list is to be grouped by chain family.